A `user.interrupt` event, sent to a Claude Managed Agents (beta) session with an active outcome, pauses work on that outcome. An outcome is a target result that a grader evaluates against a rubric. The interrupt sets the `result` of the `span.outcome_evaluation_end` event to `interrupted`, and a new outcome can then be started. The end event is emitted even when the grader had not begun evaluating; its `outcome_evaluation_start_id` is then an empty string.